Six hundred developers at an insurance company are about to start using Claude Code through a shared gateway, and Ingrid has to decide how many containers to run. Her first spreadsheet treats a request as finished as soon as the first words of the reply appear.

That assumption doesn't fit Claude apps gateway. By default, each replica, meaning each running copy of the gateway, sends at most 256 requests upstream at the same time. A streaming response counts against that limit until the stream ends, so a long reply occupies its slot for its whole duration.

Ingrid should plan around the number of requests open at the same moment at peak, with 256 slots per replica at the default. A request that arrives when all slots are taken waits inside the gateway for a free one.